Logging token usage after a streamed Claude API reply requires the finished message, since that is where the final figures can be read. A script using the Anthropic Ruby SDK can print the text first and then ask the stream for the assembled result. That request waits for the stream to end before returning, and the returned message carries `usage.output_tokens`. The method to call is `stream.accumulated_message`.

```ruby
stream = client.messages.stream(
  model: :"claude-opus-5-6",
  max_tokens: 64000,
  messages: [{ role: "user", content: "Explain how tides work" }]
)

stream.text.each { |text| print(text) }

message = stream.accumulated_message
puts message.usage.output_tokens
```